**Recognizing a routing file**

A routing file is identified by the data-consolidate skill in Claude for Manufacturing through its header signature, as is an operation actuals file. Matching is case-insensitive, and punctuation is folded as in rung 3 of the skill's normalization ladder, the step that collapses forms like `PN-4471-B` and `PN_4471_B`. A routing must carry a part number, an operation sequence (`op_seq`, `operation`, `oper no`), a work center or resource, a setup time and a run time per unit. It usually also has revision, operation description, a time unit column, an as-of or effective date and an outside-processing flag.